Following a fullscreen crash at startup, Claude Code puts the user in the classic renderer, and the user can settle there or retry. Settling needs no relaunch in this situation: the choice is stored in the `tui` setting by running `/tui default`. Retrying the research preview fullscreen rendering takes `/tui fullscreen`. A retry that again fails to finish starting is worth a report, which `/feedback` inside Claude Code or a GitHub issue on the claude-code repo can carry.